**Questions Teams Ask Before Running `/claude-api cost-optimize`**

*What do we have in hand when the workflow finishes?*
Two deliverables. The first is the cost profile and plan, a written account of where the Claude API spend goes and which levers address it. A lever is one adjustable way of cutting cost per completed task, such as prompt caching, batch processing or lower `effort`. The second deliverable is the changes themselves.

*Will it always find something to cut?*
No. Candidate levers have to clear a ranking floor before they are recommended. If none does, the changes deliverable reads "no changes recommended". The workflow treats that as success and says it plainly. It does not invent a lever to fill the report.

*We already have an eval. How does it come into play?*
An eval makes it possible to check cost and quality together, and there are two ways to use it. The cost workflow's validation step can measure the levers on its own shortlist against the eval, one change at a time, keeping or reverting each. The other route is `/claude-api hillclimb` with the goal "Cut cost per request", which runs its own search.

*Can we see the whole process carried out before trying it on our code?*
Anthropic's cookbook "Cost optimization on the Claude API" is a runnable worked example that goes through the workflow end to end. It is at `https://platform.claude.com/cookbook/cost-optimization-cost-optimization`.